**Where do @-mentions work in Claude Code?**

*I believed @-mentions choked on paths with spaces and couldn't be used in slash command arguments. I also wish they'd suggest files from my home Claude folder. Has any of this changed?*

All of it changed in August 2025. Claude Code 1.0.70 (August 7, 2025) added support for @-mentions in slash command arguments. Version 1.0.83 (August 18, 2025) added support for files with spaces in their path. On the same day, version 1.0.84 added `~/.claude/*` files to the @-mention suggestions, with the aim of making it easier to edit agents, output styles and slash commands. Version 1.0.84 was the first to follow all three improvements.